A museum copywriter, Tobias, knows exactly how the wall labels should sound: dry, short, a little wry. Each time he tries to spell that out for Claude, he adds another adjective, and the description still feels incomplete to him.

Some requirements are hard to put into words, and this is where examples in a Claude prompt earn their place. They show rather than tell. Instead of describing every nuance of the voice, Tobias demonstrates it by pasting in an object description together with a finished label he likes, wrapped in `<sample_input>` and `<ideal_output>` tags. Demonstrating the result directly makes the prompt more reliable and helps Claude grasp a complex requirement that an explanation alone would struggle to carry.